**Q: We want a contractor to alter our modified copy of a GPLv3 program, and a hosting firm to run it for us. Does the license say anything about handing copies to them?**

It does, in section 2. GPLv3, which anthropics/skills reproduces in THIRD_PARTY_NOTICES.md as the license for FFmpeg 7.0.2, lets you convey covered works (the program or works based on it) to others for the sole purpose of having them make modifications exclusively for you, or provide facilities for running those works.

Conditions attach. You must comply with the license when conveying all material whose copyright you do not control. The contractor or host must act exclusively on your behalf, under your direction and control, on terms that prohibit them from copying your copyrighted material outside their relationship with you.